**Q: My AWS profile gets credentials from a helper script via `credential_process`. I was going to keep the script in the repo I open over SSH. Fine?**

Move it out of the repo. In a Claude Desktop SSH remote session on Amazon Bedrock that uses the host's profile, Claude Code runs the `credential_process` program outside the sandbox. The safest location is one that the user can't write to.

At minimum, place the program where no other user can change it, and outside all of these: the folder the session was opened in, every folder listed in `allowedWorkspaceFolders`, and the other places where the sandbox lets commands write. Using the host's profile requires Claude Desktop 7.37095.0 or later and a Linux or macOS host.